Halfway through a long agent session, a teammate merged a rewrite of the seating chart module for a wedding planning tool. The agent went on describing functions that had just been removed, and the developer supervising it suspected a bug.

Nothing was broken. With self-hosted Claude Managed Agents, a session can start with the Git repository cloned in its sandbox, but the server doesn't refresh that clone afterward. Commits that reach the Git host later don't appear in the sandbox by themselves. To bring them in, the developer has to tell the agent to fetch newer commits, with an instruction such as this:

```text
New commits were merged since this session started. Fetch them before you continue with the seating chart work.
```